**Can the weekly "why did the number move" write-up just be waiting for me before Monday standup?**

It can, with a scheduled task in Claude Cowork. Either ask Claude to set one up or open Scheduled in the sidebar. An example request:

```
Set up a scheduled task for every Monday at 7am: run /metrics-review for the prior week, write the narrative and charts to Product/metrics/<week>, and flag anything that moved more than 10% week over week.
```

The task runs `/metrics-review`, the metrics analysis skill from the Product Management plugin, against the prior week's data. It isolates the driver and writes the narrative and charts to that week's folder. If you've customized the skill, the customized version writes the narrative.